**Handoff memo: the Claude Managed Agents chat client you're inheriting**

Welcome aboard. You asked why our two-year-old-style blocking client doesn't use async tools, the Managed Agents setting that lets an agent keep working while its tool calls run. Here is what to know before you touch it.

*The existing client stays as it is for now.* Async tools suit new sessions and new deployments. They change how a client must answer tool calls, so the guidance for a client that already exists is to leave them off. The same goes for anything on Amazon Bedrock and for any model without async tools support.

*For the new service, decide at creation.* In the Python SDK it looks like this:

```python
session = client.beta.sessions.create(
    agent=AGENT_ID,
    environment_id=ENVIRONMENT_ID,
    async_tools={"type": "enabled"},
)
```

There is no second chance. A session update can't enable async tools on a session that lacks them, and it can't disable them on one that has them.

*Don't guess about sessions other teams hand us.* The session response includes `async_tools`, so our code should read it whenever it picks up a session it didn't create.

*Mind the one exception.* A self-hosted Claude Managed Agents server drops that field from its session responses. In the Java, C# and PHP SDKs, reading the missing field throws an error, which matters if you port the check to one of those languages. Async tools should be off on such a server in any case. A self-hosted server and a self-hosted sandbox are different things, and this exception concerns the server.

When you do enable async tools on someone's behalf, tell them, and leave them off if they say no.